A 10% sample, in place of every extraction, is what the `/ai-tool-handoff` skill will quality-check (QA) once a user changes AI bulk-review trust from "check every row" to "spot-check 10%". That trust level is an M&A setting in the practice profile of Anthropic's corporate-legal plugin (repository anthropics/claude-for-legal). The case is one of the examples of a downstream effect for Claude to explain, given in the `/corporate-legal:customize` skill.